**Q: I get the pieces separately, but I'd love to see Projects, MCP and Skills used together. Does Anthropic show a worked example?**

It does. The guide "Skills explained" (March 5, 2026) assembles a research agent for competitive analysis. It begins with a "Competitive Intelligence" Project, a workspace holding industry reports and market analyses, competitor product documentation, customer feedback from a CRM and previous research summaries, plus project instructions. Next come MCP (Model Context Protocol) servers for Google Drive (shared research documents), GitHub (competitor open-source repositories) and web search (real-time market information). The third step creates a "competitive-analysis" Skill, a folder of instructions that Claude loads when relevant. A later step, for Claude Code or the SDK only, adds specialized subagents.